**I've got a chatbot token for Zoom. What do I send so the bot posts something, and how do I know who to address it to?**

The Team Chat skill of the partner-built Zoom plugin, in Anthropic's knowledge-work-plugins repository, sends bot messages with `POST https://api.zoom.us/v2/im/chat/messages` and a bearer token. The JSON body has four fields. `robot_jid` is your bot's JID, which the example reads from the `ZOOM_BOT_JID` environment variable. `to_jid` and `account_id` are taken from the webhook payload, as `payload.toJid` and `payload.accountId`. `content` holds the message itself.

```javascript
const response = await fetch('https://api.zoom.us/v2/im/chat/messages', {
  method: 'POST',
  headers: {
    'Authorization': `Bearer ${accessToken}`,
    'Content-Type': 'application/json'
  },
  body: JSON.stringify({
    robot_jid: process.env.ZOOM_BOT_JID,
    to_jid: payload.toJid,
    account_id: payload.accountId,
    content: {
      head: { text: 'Build Notification', sub_head: { text: 'CI/CD Pipeline' } },
      body: [{ type: 'message', text: 'Deployment successful!' }]
    }
  })
});
```

Note the casing: the request uses `to_jid`, while the payload uses `toJid`.